**We never set up terminal login on self-hosted Claude Managed Agents, since everyone here prefers the browser. Can we skip it and configure only the console?**

You can't skip it. The console on a self-hosted Claude Managed Agents server signs people in through the same identity provider application that you register for the terminal login. So the first step is setting up single sign-on, including the part that lets developers log in from a terminal.

After that application exists, add your server's HTTPS address to it as a second redirect URI. It must end with a trailing slash:

```
https://cma.example.com/
```

Also allow the origin `https://cma.example.com` for cross-origin (CORS) requests in the identity provider.